**`response.content` and the text-block join**

`response.content` holds the blocks that `client.messages.create` returns in the Anthropic Python SDK. The March 2024 Claude Cookbook tutorial on RAG with Claude and MongoDB extracts the answer from `claude-opus-5-5` by joining only those blocks whose `type` is `"text"`. Its `handle_user_query` function then returns the joined text alongside `search_result`, the string compiled from the vector search results.

```python
response_text = "".join(block.text for block in response.content if block.type == "text")
return response_text, search_result
```